Writing a dashboard for his fintech team, Oluwaseun wants to show how each login stored in Claude Tag signs in to its service. He asks whether he can hard-code a fixed set of cases.

The type to read is `BetaClaudeTagBundleCredentialAuth`, which describes how a Claude Tag Bundle credential authenticates. A Bundle holds credentials for the sessions that use it. The type is one of 11 listed types, and three of them are:

```
BetaClaudeTagBundleCredentialBearerAuth
BetaClaudeTagBundleCredentialBasicAuth
BetaClaudeTagBundleCredentialAnthropicOIDCAuth
```

Eight more complete the listed set. A fixed set of cases is still not enough, because a response can have a type that is not listed. Oluwaseun adds a fallback branch to his dashboard code, so that a credential with an unfamiliar authentication type is shown in a generic way.